If web search and web fetch become active again after a mid-session tool change, or the permission policy has fallen back to `always_allow`, the replacement array probably lost some settings. In the Claude Managed Agents beta, `sessions.update()` swaps out `agent.tools` entirely, and earlier restrictions survive only when they are sent again. A bare Python entry like the following discards them:

```python
{"type": "agent_toolset_20260401"}
```

The fix is to resend the toolset's `default_config` and `configs`, along with the `permission_policy` of every custom tool.